`round_closes_turn`, in `commerce_common/turn.py` of Anthropic's `commerce-agents` repository, belongs to the loop that `merchant_agent_runtime` gives a model before 5.5, where a turn ends on its chips. That earlier-model loop also sends the context as a second system block, uses forced grounding reads, and includes the staging reminder. It compacts a long `messages` list too, so when the `turn_complete` event has a nonzero `results_cleared`, the host stores the whole list again. The "Earlier models" part of `docs/deployment.md` compares the two loops.